`deletion_protection` is an optional Boolean argument of the `anthropic_service_account` resource in the Anthropic Terraform provider (public beta). It controls whether Terraform refuses to destroy or replace the service account, an operation that archives the account. The default is `true`. Anyone who wants to destroy or replace the service account must set the argument to `false` and apply that change first:

```terraform
resource "anthropic_service_account" "example_service_account" {
  name                = "ci-deploy-bot"
  deletion_protection = false
}
```